**Q: I'm wiring up my first AI agent to call an internal API. What's the minimum acceptable way for it to authenticate?**

Anthropic's guide "Zero Trust for AI agents" answers this in its Foundation tier, the minimum viable level of security. For service authentication, Foundation means short-lived tokens issued by an identity provider, with automatic refresh. You implement OAuth 2.0 or a similar token-based scheme and issue tokens whose expiration is measured in minutes. Token refresh is automated so that no human has to step in. Credentials are never embedded in code or configuration files. The guide says static API keys and shared service-account passwords no longer count as a legitimate entry point, even at Foundation.